**A message that was sent but hasn't arrived on the other machine**

When Claude sends a cross-session message to one of your Claude Code sessions on another computer, delivery relies on that computer's Remote Control connection. If the connection is down, the send still goes through and arrival waits until the machine has reconnected. You can spot this situation in advance by running `/list-agents`, the listing of sessions Claude can reach, where the affected session's status reads `offline`.